**Archive vs. pause for a scheduled deployment: can I undo either one?**

Only pause can be reversed. For a scheduled deployment in Claude Managed Agents (beta), which runs an agent on a recurring cron schedule, archiving is terminal: the schedule ends and the deployment can't be modified afterward. Pausing just holds back scheduled triggers until you unpause. Choose pause for a temporary stop, such as holding a weekly report over a holiday, and keep archive for a job you're finished with. Both calls in the Python SDK:

```python
# Temporary: can be unpaused later
client.beta.deployments.pause(deployment.id)

# Final: schedule ends, no further changes
client.beta.deployments.archive(deployment.id)
```